**Q: I added tables to my database and called `load_data` again on the cookbook's `VectorDB`, but searches still return only the old columns. Doesn't it refresh?**

It doesn't. In the Claude Cookbook guide "Text to SQL with Claude" (September 23, 2024), the Python `VectorDB` class stores schema embeddings for retrieval, and `load_data` runs only when no embeddings are loaded. On a populated store it does nothing:

```python
def load_data(self, data):
    if not self.embeddings:
        texts = [item["text"] for item in data]
        self.embeddings = [
            emb
            for batch in range(0, len(texts), 128)
            for emb in self.client.embed(
                texts[batch : batch + 128], model="voyage-2"
            ).embeddings
        ]
        self.metadata = [item["metadata"] for item in data]
        self.save_db()
```

On an empty store, it takes items with `"text"` and `"metadata"` keys, embeds the texts through VoyageAI in batches of 128, keeps the metadata and saves.